Each Friday, a seed company uploads the week's new product entries and has the Claude API write a short growing guide for each one. Nobody reads the guides until Monday, yet the script sends them as ordinary requests and waits for every answer, draining the API credits included with the company's Claude Team plan.

The Message Batches API suits this job. It is meant for work that doesn't need an immediate response, and it costs 50 percent less, so the same guides take a smaller share of the monthly credits. The saving applies equally to credits from a Claude Max or Ultra plan. The developer moves the weekend guide job to the Message Batches API and leaves the site's live gardening chat on regular requests, because a shopper there is waiting for the reply.